Noor manages developer tooling for a mobile app company. She chose a moderate effort setting for Claude Code across the team, then learned that several engineers raise it whenever they like. Her workaround so far has been reminders in team chat.

The managed `effortLevel` key that she deployed is a default. Developers can change it with the `--effort` flag, the `/effort` command, or the `CLAUDE_CODE_EFFORT_LEVEL` environment variable. The key that limits the choice is `maxEffortLevel`, which caps the level.

Noor adds `maxEffortLevel` to her managed settings. Claude Code reads it from every admin source and applies the lowest cap, which requires v2.1.267 or later. A developer who sets a lower cap in their own settings or with `--settings` gets that lower one, but no source can raise the cap.